**Finding where Claude API tokens go**

To learn which model, workspace or API key accounts for an organization's Claude API consumption, you need usage figures tracked along those three dimensions. To judge caching, you need cache creation and cache read counts separated from uncached input and output tokens. Server tool activity, such as web searches, is another quantity worth measuring. The usage tracking capabilities of the Usage & Cost Admin API cover all of these needs.